**Hosted agent means Anthropic's container is the only place for tool calls, right?**

*I'd written off Claude Managed Agents for one project because I believed tool execution always happens on Anthropic's side.*

That belief covers only one of two options. In the first, Anthropic provisions a sandboxed container for each session (a session is one run of the agent), and the agent's tools execute inside it. In the second, the environment is `self_hosted`, and the tools execute on a worker that you run.

The choice is made through the environment, the config that describes the sandbox. Your agent config, with its tools, skills, model and system prompt, is a separate object. What `self_hosted` changes is the place where tools execute. The agent loop is the part that Anthropic runs.